A dental lab's order-tracking tools are halfway through a certificate change when one check comes back wrong. The developer's instinct is to have the admin remove the older certificate entry and see whether that clears things up.

That instinct is dangerous on a Claude Enterprise MCP tunnel, because requests fail immediately on any install that still uses a revoked certificate authority (CA). While switching to a CA that setup added, two failures each mean revoking nothing:

- `openssl verify` of the stored server certificate against the stored CA doesn't print `OK`. The switch goes no further.
- The install's CA fingerprint doesn't match the CA that setup added, as compared by an Owner (Owner or Primary Owner). The next move is to replace the CA that setup created.

On research preview tunnels, this guidance holds from release 3.0.0 onward.